**Q: I assumed `mcpFileUploadsEnabled` goes inside each server's entry so I can enable uploads per server. Right?**

No. In Claude Desktop on 3P (19.28495.1 or later), `mcpFileUploadsEnabled` and `mcpFileDownloadsEnabled` belong in the managed configuration outside any server's entry. Each key applies to every `http` entry in `managedMcpServers`, the list of MCP connectors you deploy to users' devices.

```json
{
  "mcpFileUploadsEnabled": true,
  "mcpFileDownloadsEnabled": true,
  "managedMcpServers": [
    {
      "name": "internal-search",
      "transport": "http",
      "url": "https://mcp.example.corp",
      "oauth": true
    }
  ]
}
```

The first key lets Claude send files to servers that support it, and the second lets Claude save files they offer. Both default to off. They don't work in a HIPAA-ready organization on the Enterprise Admin Console or in Code sessions on an SSH host, and Code sessions in WSL need 20.24353.0 or later.